Automatic deletion of idle sessions, which covers Code sessions when `codeSessionRetentionDays` is set, has a version-specific hazard in Claude Desktop on third-party (3P). Before Claude Desktop 6.28899.6, the app can delete an imported Code session soon after the import if the session's last activity is older than the retention period. The general rule, by contrast, counts idle time from the import when the import is later than the last activity.